Running an agent's tools on your own infrastructure moves several security duties to you. You harden the image, control outbound traffic, protect keys and per-session credentials, separate workloads, limit what tools can touch, decide how long logs live, and look after local memory store copies. Anthropic still covers multitenant isolation, agent-context minimization, and the integrity of sessions and work queues, as it does for any environment. This split is the shared responsibility model of self-hosted sandboxes in Claude Managed Agents, a beta feature.